An Etsy seller setting a price needs to know which fees apply in their own country, how much money remains afterward, and what figure to charge to reach a desired profit. The Claude marketplace lists a plugin that covers those three questions, described as showing "every Etsy fee for your country, what is left for you, and the price you need for the profit you want." Its name is Product Pricing for Etsy.